A ferry-timetable chatbot on Amazon Bedrock has always used a model ID whose prefix keeps its traffic within one geography, and the operations team would like that setup to stay as it is. The developer finds the Claude Opus 5.6 ID for `bedrock-runtime` and is about to paste it in:

```text
global.anthropic.claude-opus-5-6
```

Pasting it would change the routing. The `global` prefix lets AWS route requests worldwide. Keeping Claude Opus 5.6 requests in a single geography requires that geography's prefix in place of `global`. Reusing the chatbot's current prefix isn't automatically safe either, because Claude Opus 5.6 might not take it. The developer should check which prefixes the model accepts before switching, then decide with the operations team whether an accepted prefix matches the geography they want.